Rosalind, a retired music teacher, gets more strange messages every month. She already talks with Claude about recipes and travel plans, and she wonders whether she could check a doubtful link in the same place, before she opens it.

The Claude marketplace on claude.com has a listing aimed at that need. It is called McAfee, and its one-line description reads "Instant scam protection for messages, links, and more". According to the listing, McAfee brings real-time scam detection directly into Claude, so that users know what to trust before they click. The listing sums up the idea as "Steer clear of scams while you chat", which matches Rosalind's wish to do the checking inside a conversation.

To get it, she goes to the McAfee page in the marketplace and selects "Add to Claude", a link that opens in a new tab.